OpenLens offers three kinds of analysis of a brand's presence in AI-generated answers, according to its Claude marketplace listing. Users can compare their brand against competitors. They can see which sources the AI engines it covers, such as ChatGPT, Perplexity, and Gemini, cite. And they can track how the brand's presence shifts over time.